**Do I need a recurring job after onboarding a customer to ZDR?**

*Asked by an ops engineer:* Our platform moved an end customer to zero data retention (ZDR) on Covered Models after Anthropic approved their application. I'd like to close the ticket. Is anything left to run?

*Answer:* Yes, a scheduled check. Anthropic can withdraw an approval, and the Claude API returns no error when a request goes through the wrong workspace, so failed calls won't warn you. On a schedule, retrieve each end customer's user profile and read the `data_retention_exemption` status. Cover every customer you moved. When a status is no longer `active`, send that customer's requests back through the workspace with 30-day retention.